**One request for agent, environment, async tools and files**

With an agent ID, an environment ID and an uploaded file's ID in hand, a Go program can create a fully configured Claude Managed Agents session in a single request. The agent must have been created earlier. Async tools are switched on by giving `AsyncTools` the `OfEnabled` variant of `anthropic.BetaManagedAgentsSessionAsyncToolsParamsUnion`. The beta method in the Anthropic Go SDK that accepts all of this is `client.Beta.Sessions.New`.

```go
params := anthropic.BetaSessionNewParams{
    Agent:         anthropic.BetaSessionNewParamsAgentUnion{OfString: anthropic.String(agent.ID)},
    EnvironmentID: environment.ID,
    AsyncTools: anthropic.BetaManagedAgentsSessionAsyncToolsParamsUnion{
        OfEnabled: &anthropic.BetaManagedAgentsSessionAsyncToolsEnabledParams{},
    },
    Resources: []anthropic.BetaSessionNewParamsResourceUnion{{
        OfFile: &anthropic.BetaManagedAgentsFileResourceParams{
            FileID:    file.ID,
            MountPath: anthropic.String("/data.csv"),
        },
    }},
}
session, err := client.Beta.Sessions.New(ctx, params)
if err != nil {
    panic(err)
}
```